**Q: Claude asked for `left_click`, `type` and `screenshot` in one turn. What exactly do I send back?**

Send three `tool_result` blocks, all in the next `user` message. The computer toolset (`computer_toolset_20260801`) on the Claude API expects one result per call, and every result must echo `"toolset_name": "computer"`, just as the `tool_use` blocks carried it.

The content depends on the member tool, that is, the individual action that was called:

- `left_click`: the text `OK` is enough.
- `type`: `OK` again.
- `screenshot`: return an image.

Only two members need an image in their result, `screenshot` and `zoom`. For all the others, `OK` suffices. Don't merge the three answers into one block, and don't drop `toolset_name` from the short text results.